**Worked Example: One User Request, One Evening with Claude Code**

This example shows how Kindora, a Claude-based grant prospecting platform for nonprofits, turned a request into a feature, as told in Anthropic's case study.

**The builder.** Co-founder Justin Steele's background is in chemical engineering and philanthropy, not software development. He had never built web applications before he began coding with AI tools a few years earlier. He tried Claude Code in July 2025, after which Kindora went from working prototype to launched beta in weeks. "We pushed 10 times more code than before, with fewer errors," Steele said. Since December, the case study says, he had handled all of Kindora's development himself through Claude Code, shipping features based directly on what users asked for.

**The setting.** Kindora had been accepted into three accelerators: the AWS/Deloitte Social Entrepreneur Accelerator, the Blackbaud Social Good Startup Program and Camelback Ventures. Camelback provided a $50,000 SAFE Note investment.

**The request.** Briana Baker, a founder in one of Kindora's accelerator cohorts, wanted to teach young people how to do fundraising pitches.

**The build.** Steele sat down with Claude Code at 9 PM that evening. By 1:30 AM he had a working interactive voice tool.

**What the tool does.**
1. It acts as a funder's program officer.
2. It asks the person pitching challenging questions.
3. It then uses Claude to analyze the transcript against a nonprofit sales training curriculum.

**Test and delivery.** Steele practiced a pitch to a real foundation. The tool pushed back on his nonprofit being early-stage, asked about impact measurement and flagged where he had waited too long to lean into storytelling. It was ready to use when he showed it to the cohort the next morning.